A travel planner who delegates bookings to an agent asks whether anything besides her own tap on "approve" looks at what the agent is about to do.

In Claude Duet, Anthropic's agent for acting on a user's behalf, a separate automated check runs alongside important actions. It is built on the auto mode classifier from Claude Code and extended for Claude Duet. Its job is to assess whether the action matches the user's intent, in this case whether it fits what the planner wanted. Like the approval card, where she approves actions herself, the check sits outside the model.

Anthropic states a limit: text hidden in a page can try to sway the check. For that reason, it is one safeguard among several and not the only defense.